An engineer timed caching on a Claude API workload but never got to a shorter prompt, which also bears on the team's decision. A write-up that mentions caching alone keeps quiet about the gap. A write-up that lists every conceivable option buries the two that count. The sound version names both, gives the measured result for caching, and says that the shorter prompt is untested. In Claude API latency optimization, the silent write-up commits the failure called "hiding what wasn't tried", and the overlong one commits padding.